Five fields record the result of tracing a general ledger versus subledger break: `key`, a one-sentence `root_cause`, an `owner`, an `expected_clear_date` written as YYYY-MM-DD or left null, and an `action`. One such JSON object is returned per traced break:

```json
{
  "key": "...",
  "root_cause": "one sentence as above",
  "owner": "ops | reference-data | accounting | upstream-system",
  "expected_clear_date": "YYYY-MM-DD or null",
  "action": "monitor | adjust | raise-ticket | suppress"
}
```

This output format belongs to break-trace, a skill of the GL Reconciler agent plugin in Anthropic's `anthropics/financial-services` repository.